**Q: When I update an agent's `multiagent` block in Claude Managed Agents, is it a merge or an overwrite? I want to add one subagent without losing anything.**

An update that keeps the `multiagent_20261001` type (beta; unavailable on Amazon Bedrock) changes only what it sends. A setting or field you leave out keeps its stored value. One sent as `null` takes its default, and so does everything inside it. A `predefined_agents` list, which names agents you've created, replaces the stored list, so send the existing entries along with the new one:

```json
{
  "multiagent": {
    "type": "multiagent_20261001",
    "subagents": {
      "type": "enabled",
      "predefined_agents": [
        { "type": "agent", "id": "agent_01J8XkN5uT3vHpLqRfWdY2" },
        { "type": "agent", "id": "agent_01HqR2k7vXbZ9mNpL3wYcT" }
      ]
    }
  }
}
```

This update omits `workflows` and `advisor`, so both stay as they were.